An old laptop under a desk at a fish market runs a timer that starts a price-sheet agent at four each morning. The laptop keeps going to sleep, and the developer wants the timing handled in the cloud.

The agent runs on Claude Managed Agents on Amazon Bedrock (beta), where scheduled deployments, the scheduling feature described in the guides for the Claude API, are not available. The service to use is Amazon EventBridge Scheduler, which can start sessions on a schedule. Each session that it starts is a new session, so its `environment_id` must hold the Amazon Resource Name (ARN) of a sandbox. With the ARN of an Amazon Bedrock AgentCore Runtime, the tools run in the market's AWS account and the laptop is no longer involved.